Time-off balances and requests are among the Justworks records that HR admins can access within Claude. Balances reports are covered by `create_time_off_balances_report` and `get_time_off_balances_report_by_id`. Requests are covered by `list_time_off_requests` and `review_time_off_request_by_id`, while policies have `list_time_off_policies`. Together these five make up the time-off tools of the Justworks Official MCP Server, which is listed in the Claude marketplace.